**A colleague told me eager tool input streaming is limited to Opus, Sonnet and Haiku. We run Fable and Mythos, so are we out of luck?**

Your colleague's list is incomplete. Fine-grained tool streaming, the Claude API feature that sends a tool's input as it is generated once `eager_input_streaming` is `true` on the tool, also covers both of your families. On the Fable side, it works with claude-fable-5-2, claude-fable-5-1 and claude-fable-5. The supported Mythos models are claude-mythos-5-2, claude-mythos-5-1, claude-mythos-5 and claude-mythos-preview.

Enable streaming on the request as well, and be ready for partial or invalid JSON, since the API doesn't validate input streamed in this mode.